**Matching an MCP notification to its subscription**

A client needs a way to tell which subscription an incoming notification belongs to, and notifications have no top-level `id` to go by. Version 2026-07-28 of the Model Context Protocol (MCP) handles this by reusing the JSON-RPC ID of the request that opened the stream. If the client's `subscriptions/listen` request had ID `4`, all notifications on that stream are tagged with `4`. The tag lives in each notification's `_meta` object under the key `io.modelcontextprotocol/subscriptionId`.